# Session history in the Claude Agent SDK for Python

A session accumulates a transcript, and a long-lived application has to know what that transcript holds, who started each turn and which system prompt applies.

**Who started a turn.** Not every turn comes from the application. Version 0.2.137 gave `UserMessage` and `ResultMessage` the field `origin: MessageOrigin | None`, which records why the turn was initiated. Prompts that the application submitted are marked `"human"`, in contrast to scheduled triggers, peer messages, background-task notifications and other session-injected turns. The types `MessageOrigin`, `MessageOriginKind` and `TaskNotificationOriginSubkind` were exported with it.

**Resets.** A `/clear`, or another flow that discards the transcript, can reset the conversation mid-session. The CLI emits a `conversation_reset` frame, which 0.2.137 surfaced as the `ConversationResetMessage` dataclass holding `new_conversation_id`, `uuid` and `session_id`. The `Message` union grew by this member, so exhaustive matching with `assert_never` must be updated.

**Rewinds.** A truncating resume continues from an earlier point and discards what came later. Two `ClaudeAgentOptions` settings from 0.2.137 support it: `resume_session_at` forks the session at an earlier transcript entry, and `resume_drops_turn` validates that the discarded entries belong only to a specific turn. Used as a pair, they rewind to before the last prompt without silently dropping messages the application never observed.

**The system prompt across resumes.** Version 0.2.153 added a `snapshot` field to `SystemPromptPreset` and a new typed dict, `SystemPromptCustom`; CLI 2.1.257+ is required. A True `snapshot` makes the session retain the system prompt recorded on its first request, which improves prompt caching across resumed sessions. A False value rebuilds the prompt on every request, which suits iterating on `append` text.